An editor refreshes the page after a research run and wants to check which searches the analyst made.

The Chat SDK × Claude Managed Agents quickstart in anthropics/claude-quickstarts keeps that record as a tool-call trace. It collects every `agent.tool_use` name with an input hint, marks failures from `agent.tool_result`, and posts the list as a fenced ```` ```tools ```` message when a turn ends cleanly (`toolsFence` in `src/brief.ts`). The trace is never stored. `/api/history` re-derives it from the session's event log, so a reload or replay keeps it.

The page shows it as a collapsed, expandable list in plain text only, because tool inputs can quote text from pages the agent read. Since the trace is a plain text post, a non-web adapter shows the raw fence; filter it out or re-render it per surface before shipping there.